`connection_status.type` is the field in the `GET /v1/user_profiles/{id}` response that describes a user profile's connection to your Claude Platform OAuth app (beta). It has three values. `connected` means that a connection to your app is active, and the Claude Console shows **Linked**. `disconnected` means that the profile was linked and its connections have ended, shown as **Unlinked**. `not_connected` means that the profile has never been linked to your app, shown as **Not linked**.